**Q: I assumed I could get my money back on a Claude subscription whenever I wanted, like a store return. Is that how it works?**

No. The default rule for paid Claude plans is that payments are non-refundable. There are two exceptions: cases that Anthropic's Consumer Terms of Service expressly provide for, and cases where the law requires a refund. A payment that falls under neither exception won't be returned. If your payment is one that the Terms of Service define as refundable, you can start a request from your Claude account by opening "Get help," messaging support, and choosing "Claude Refund Request." The prompts there check whether you're eligible.